Swapping the positions of two unchanged tool definitions between turns leaves replayed reasoning valid on the Claude API, and so does appending a deferred tool that has not been referenced so far. Position is irrelevant because the comparison is by tool name. The appended tool qualifies only if it carries `defer_loading: true` and remains unreferenced. Both cases concern the `tools` array as seen by the prefix check of preserved thinking, the test that the conversation preceding a `thinking` block has not been edited.